Key revocation on Claude Platform has delayed effects and clear limits. Once a customer-managed key (CMEK), held in your own key management service, has taken effect, requests to the workspace start failing up to an hour after you revoke or disable it. Anthropic stops being able to decrypt the data it protects within about an hour of the disabling. A small set of records stays outside the key. The action deletes no data, and reads that already happened aren't undone.